# Decision guide: which values to change in the MCP authorization examples

The Model Context Protocol (MCP) authorization examples for protocol version 2026-07-28 exist in TypeScript, Python and C#. All of them guard a server whose only tool is `add`, reachable at `http://localhost:3000/mcp`, and all expect RS256-signed JWT access tokens that carry the `mcp:tools` scope. Answer these questions about your authorization server, the service that issues the tokens, before running one.

**What is its issuer?** Copy the `issuer` value from its metadata exactly into `ISSUER`, and put the address of that metadata into `METADATA_URL`. C# spells these `issuer` and `metadataUrl`.

**Does the issuer contain a path?** If so, the two discovery standards place the path differently. For the issuer `https://auth.example.com/tenant1`:

| Standard | Metadata URL |
| - | - |
| RFC 8414 | `https://auth.example.com/.well-known/oauth-authorization-server/tenant1` |
| OpenID Connect | usually `https://auth.example.com/tenant1/.well-known/openid-configuration` |

**Does it sign with RS256?** If it does, leave the algorithm alone. Otherwise replace `RS256`, which the C# example writes as `RsaSha256`. Python adds a condition when you change it: the keys that the authorization server publishes must then have an `alg` value.

**What does it put in `aud`?** The `aud` claim is the token's audience, and the examples expect it to be the MCP server's URL. An authorization server that writes its own identifier there needs a different expected value.

| Setting | TypeScript | Python | C# |
| - | - | - | - |
| Issuer | `ISSUER` | `ISSUER` | `issuer` |
| Metadata address | `METADATA_URL` | `METADATA_URL` | `metadataUrl` |
| Algorithm | `RS256` | `RS256` | `RsaSha256` |
| Expected audience | `audience` | `audience` | `ValidAudience` |